Getting more relevant responses from Claude is one benefit that Anthropic attaches to letting Claude work with a person's own tools, databases, and applications. Its Claude partners page describes how this is offered: users pick from a variety of options that are powered by the Model Context Protocol (MCP). Anthropic calls these options plugins.